**One mandatory resource, one optional resource**

If your cloud team can deliver only one thing before an Enterprise Frontier Safeguards setup on Claude Platform, ask for the bucket. The beta can't be used without a bucket of your own, whereas a workspace with no customer key falls back to an Anthropic-managed key. Whichever resources you bring, you add them for the whole organization: open the Data retention page in the Claude Console and set the selector at the top to **Organization**.